Nomura Research Institute (NRI) has applied AI to its own work through what Anthropic's case study calls internal production innovation. The case study reports productivity improvements of up to 85% in testing processes and 40% in development processes. It says these measurable results support the Japanese consulting and IT solutions firm's continued AI expansion across Japanese businesses.